Two conditions trigger a summary in a Python chat loop: the conversation has passed a token limit, and another turn is still coming. Each turn appends the question, calls `client.beta.messages.create` with `betas=["compact-2026-09-04"]`, and appends `response.content`. It then measures size, including the reply that the next request will carry:

```python
conversation_tokens = response.usage.input_tokens + response.usage.output_tokens
```

Anthropic's sample sets an intentionally low limit of 2,000. Past it, the loop repeats the call with the same model and system prompt, `max_tokens=16000` and `compaction={"type": "summarize"}`, which makes it an on-demand compaction request (Claude API beta).